**`parent_tool_use_id` in the Multi-Agent Research System demo**

`parent_tool_use_id` links a tool call to the subagent that made it in the Multi-Agent Research System, the Python `research-agent` demo in `anthropics/claude-agent-sdk-demos`. When the Lead Agent spawns a Researcher subagent through the `Task` tool, it gets an ID such as "task_123". Every tool call from that Researcher then includes:

```
parent_tool_use_id = "task_123"
```

The demo's hooks, which intercept tool calls, read this ID to identify the calling subagent.